In a managed-agent session with no open Office app, there is no live Excel workbook to drive. The Model Builder plugin for Claude, which otherwise builds financial models live in Excel, covers this case with a headless skill that writes a .xlsx file to disk instead. The name of that skill is `xlsx-author`.